TAMKO Building Products sees the payoff from AI in its plants and on its balance sheet, according to Chairman and CEO David Humphreys. He listed a plant the company doesn't have to build, five more points of uptime, millions of dollars out of inventory, and a new shingle developed in half the time. Humphreys added that TAMKO has retired three software tools whose work Claude now does.